**Q:** New admin here. A user on Windows gets "Ask your IT team to fix the configured SSH program" in Claude Desktop, and I'm the IT team. We use an ssh.exe installed in each user's AppData folder. Where do I start looking?

**A:** Start on the card itself. Select **View details** and look for the line that begins with `Claude needs:`. Read that line first. If the card has no `Claude needs:` line, read the `ssh:` line instead: `%LOCALAPPDATA%` in it means that Claude Desktop rejected the `sshClientPath` value, and a path without the variable means that the user has no `.exe` file there. This order applies to a per-user OpenSSH client under `AppData\Local`, which Claude Desktop 4.4212.0 or later supports for SSH remote sessions.